# A new analyst's questions about the EDR sensor in Claude Cowork

A security lead briefs a new analyst on the beta integration, available on Team and Enterprise plans, that runs an endpoint detection and response (EDR) sensor in Claude Cowork on Claude Desktop.

**Analyst:** Our laptops already have a sensor. Why add another?

**Lead:** Cowork runs its shell commands and code in an isolated virtual machine, the VM, whether people use Cowork alone or in the unified Claude experience that joins chat and Cowork. The laptop's sensor can't look inside. Running the sensor in the VM sends that activity to our usual console.

**Analyst:** When is the VM running?

**Lead:** From the first moment something needs it, usually when the user opens Cowork, until Claude quits or the user signs out.

**Analyst:** How much is visible to the sensor in there?

**Lead:** Activity and content in the VM, which can include prompts, files, and Claude's responses. The sensor sends data to our EDR vendor.

**Analyst:** Does Anthropic get a copy?

**Lead:** No. Anthropic doesn't receive that data or control it, and our vendor isn't handling it for Anthropic.

**Analyst:** Suppose we pull the settings from our mobile device management (MDM) tool. Is the sensor gone?

**Lead:** Not if it's already installed. Removing the MDM settings doesn't remove it. Claude just no longer runs the sensor package when the VM starts later on.